A clinical researcher pastes a long investigator's brochure and some Phase 1 results into her first message when starting a trial protocol. She fears that only her short answers will carry forward and the detail will be lost.

The Clinical Trial Initialization Skill, in the clinical-trial-protocol skill of Anthropic's anthropics/healthcare repository, tells Claude to capture substantial documentation from the initial prompt as `initial_context`. That field is preserved in the waypoint file, `waypoints/intervention_metadata.json`, to give later steps context for protocol development. Qualifying material might include technical specifications or an investigator's brochure, preclinical or Phase 1/2 results, competitive analysis or market research, technical architecture or chemistry data, engineering design documents or manufacturing process, and clinical rationale or preliminary efficacy and safety evidence.

Her brochure and results both qualify. Had she given only brief answers to the core questions, the field would be omitted or left as an empty string.